"Reference custom tool loop" names the sturdier of two TypeScript client patterns for answering custom tool calls in Claude Managed Agents (beta). It is the starting point for a client that real users depend on whenever either of two conditions holds: a call can need approval, or a call can take over 325 seconds. The other pattern, the basic streaming loop, doesn't handle dropped streams or restarts and stops on a tool error or a failed send. The reference loop requires `@anthropic-ai/sdk` 1.19.0 or later.